**`max_jwt_lifetime_seconds: 86400` for mixed Azure tenants**

Setting `max_jwt_lifetime_seconds` to `86400` on an Anthropic federation issuer lets it accept Microsoft Entra tokens from both Azure paths to the Claude API. Use it when a single Entra tenant runs Entra Workload Identity pods on Azure Kubernetes Service (AKS) as well as managed identity workloads. Managed identity tokens carry up to 24 hours between `iat` and `exp`, more than the `7500` that the Claude Console's **Connect workload** wizard sets.

```json
{ "max_jwt_lifetime_seconds": 86400 }
```